Priyanka, a cloud engineer at a logistics firm, is scripting a change to the encryption key that her company's Google Cloud project uses with Claude on Google Cloud's Agent Platform. Her script stores the project under its readable ID, `freight-planner-prod`, and she is about to drop that value into the URL.

That is the wrong identifier. The Claude API's beta endpoint for this job, Update Google-Managed Project Data Controls, takes the Google Cloud project's number in its path, such as `123456789012`, and not the project ID. She sends a POST request to this address:

```
POST https://api.anthropic.com/v1/organizations/providers/google/projects/123456789012/data_controls
```

In her shell script, she sets `PROJECT_NUMBER=123456789012` and builds the URL with `$PROJECT_NUMBER`. Her organization must already have proved that it owns the project, and only one organization at a time can have controls turned on for a given project.